Hannah is writing a small shell helper that registers KMS keys for two business units, one on Claude Platform on AWS and one on Google Cloud (Anthropic managed). She wants to put whatever the two requests share into a single place.

For the beta Create External Key endpoint (`POST /v1/organizations/external_keys`), which creates an organization-owned config recording a KMS key for workspace encryption, Anthropic's sample requests on both clouds send the same two headers:

```bash
-H 'Content-Type: application/json' \
-H 'anthropic-version: 2026-10-21'
```

Those lines go in her common block. The `anthropic-version` header is optional for this endpoint, though both samples include it. The remaining headers are specific to each platform: the AWS call adds SigV4 signing, `x-amz-security-token` and `anthropic-workspace-id`, while the Google Cloud call adds `Authorization: Bearer $(gcloud auth application-default print-access-token)`.